**Q: A summarization call never runs tools, so can I drop my tool definitions and system prompt from the compaction request to keep it small?**

Keep them. A request for on-demand compaction (the Claude API beta behind the `compact-2026-09-04` header, triggered by `compaction: {"type": "summarize"}`) should carry the same system prompt and tools as the rest of the conversation. You're right that no tool runs during the call, but the call does read the tool definitions, and it uses the request's system prompt.

The match has a concrete consequence on a model with preserved thinking. There, a system prompt or tool list that differs from the rest of the conversation invalidates the thinking in any turns that you keep. If the conversation has no system prompt or tools, the compaction request has none either.